The Orla connector for Claude masks requisites by default. Requisites here means card numbers, IBANs and wallet addresses, which come back as a short tail like 4417, both in the field and inside free text. Orla's stated reason is that everything an agent reads is passed to a model somebody else runs. The owner can turn full detail on for one grant, and the screen where that is done tells the owner exactly what it means.